**Q: I'm fairly new to the Claude Messages API. I added `thread` to a request and now get `thread_unsupported_request`. How do I tell what it doesn't like?**

Check the error for `unsupported`. When that value is present, it names the thing that clashes with Threads. The code `thread_unsupported_request`, returned with HTTP status 400, means that your request combines `thread` with something Threads do not support. That can be a field in the request, or it can be a setting on your organization, so the cause isn't always in the request body.

There are two ways forward in the Claude Messages API. You can send the full conversation without `thread`, or you can change the field that is causing the conflict.